The official client SDKs for Claude Platform are libraries from Anthropic that let application code call Claude models. Streaming, retries and error handling are part of them from the start. They are offered in many popular languages, including Python, TypeScript, C#, Go, Java, PHP, Ruby and Rust. Of those eight, the Rust SDK carries a beta label.